Reviewing a menu-sync agent for a restaurant group, a teammate asks why Claude can click and type on delivery sites but can't attach dish photos, run scripts or view page logs.

Those are the four optional members of the browser use tool (`browser_toolset_20260801`, used with `claude-fable-5-1` on the Messages API), and they're disabled by default for two reasons. `javascript_exec` and `file_upload` widen what a manipulated page could make Claude do. `read_console` and `read_network` depend on logs that not every browser automation stack can supply, and they widen what page-controlled content reaches Claude.

Each is enabled through `configs`, and only when the application's executor implements it and the task needs it. This agent needs just the photos:

```json
{
  "type": "browser_toolset_20260801",
  "configs": { "file_upload": { "enabled": true } }
}
```

Before that ships, the executor must resolve each path and accept nothing outside a dedicated, allowlisted upload directory.